Comparing platforms for a Claude project that must link answers to document passages turns up no listed difference. Microsoft Foundry shows the Messages API as Available for all models, and the Claude API shows the same. Amazon Bedrock, Amazon Bedrock (bedrock-runtime) and Claude Platform on AWS match it, as do the Anthropic managed and Google managed versions of Claude Models on Google Cloud. That makes seven platforms with identical listed support for citations.